At a logistics company on Claude's Enterprise plan, an analyst opens last month's shipment reconciliation, which Claude worked through on his laptop. He can read everything but can't continue the work, so he files a help-desk ticket.

This symptom points to an admin setting. In the new Claude experience, which merges chat and Claude Cowork, existing Cowork tasks carry over and normally open as before. On Enterprise plans there is an added condition for tasks that ran on the user's computer: Cowork must be on for the user's role and also for the organization. If an admin turns Cowork off at either level, those tasks open read-only.

The admin handling the ticket should check both places. Cowork being on for the organization isn't enough if it is off for the analyst's role, and the reverse is also true.